A learner who studies Claude Enterprise deployment on Claude Academy starts with The plan and then moves to Structure & Identity. Access comes third, Governance fourth and Spend fifth. Visibility follows Spend, and Your rollout is the seventh and last part. This seven-part sequence is the outline of the course "Deploying Claude Enterprise with confidence: The five decisions that shape your rollout".